For a month, a training coordinator uploaded rough drafts of an onboarding plugin while it stayed hidden from staff. The final upload is polished, and she expects that opening it up will show colleagues only that one.

In a Claude Team or Enterprise organization, the availability set in **Organization settings** applies to the whole plugin, not to one version. When an Owner changes a plugin from **Not available** to another setting, or gives more groups access, the members who gain access can also open its earlier versions, including versions added while it was hidden. Her drafts would be readable.

Uploading a fix or reverting doesn't remove a file, because every version is kept. To clear the drafts from this uploaded plugin, she deletes it from its row menu, uploads the finished plugin, and sets its availability and any group settings again.